**What you print and what you run: two views of one streamed turn**

A tool-using turn streamed from the Claude API through the Anthropic Python SDK reaches the client in two forms. Events arrive while Claude generates, and they serve the screen. The completed message exists once the events are consumed, and it serves execution. A manual loop, meaning one written without the SDK's tool runner, keeps the two apart:

```python
with client.messages.stream(
    model="claude-opus-5-6",
    max_tokens=64000,
    tools=tools,
    messages=messages,
) as stream:
    for event in stream:
        if event.type == "text":
            print(event.text, end="", flush=True)
        elif event.type == "input_json":
            print(event.partial_json, end="", flush=True)
    response = stream.get_final_message()
```

A `"text"` event carries prose in `event.text`. An `"input_json"` event carries a fragment of tool input in `event.partial_json`. Those fragments arrive immediately when the tool definition has `"eager_input_streaming": True`, a top-level key that sits beside `name`, `description` and `input_schema`. A long argument such as a file's `contents` then appears as it is generated. In exchange, the server no longer validates that tool's input, so validation becomes the client's job.

Execution starts from `response`, which is fetched inside the `with` block after the iteration ends. The calls are the blocks in `response.content` whose type is `tool_use`, and each one exposes `block.id`, `block.name` and `block.input`.

Finding such a block does not give permission to run it. A turn that stops with `refusal` can cut a `tool_use` block off partway through its input. A turn that stops with `max_tokens` can leave an input that is incomplete yet parses as a valid object, and the remedy there is to retry with a higher `max_tokens`. The loop therefore reads `response.stop_reason` first and validates `block.input` second, before any tool runs.